# Troubleshooting: Compliance API activities fail to join in the SIEM

**Context.** A pipeline forwards `Activity` objects from the Claude Compliance API Activity Feed to a security information and event management (SIEM) system such as Splunk, Datadog, Microsoft Sentinel or Cribl. The `actor` object describes who acted, and `actor.type` is the discriminator to read before any other actor field.

**A person's history splits in two.**
*Likely cause:* the join uses `actor.email_address`, and the address changed.
*Fix:* join on `actor.user_id` against the identity provider's stable user identifier. It is an opaque value that is unaffected by email or display name changes and is consistent across every Compliance API endpoint and activity payload. Keep `email_address` for directory matching when no stable ID is available.

**User lookups come back empty on some rows.**
*Likely cause:* the parser assumes that every actor is a person. `user_id` and `email_address` are present when `actor.type` is `user_actor`.
*Fix:* branch on `actor.type`.

**The network or device join drops events.**
*Likely cause:* `actor.ip_address` (for network, VPN and endpoint logs) and `actor.user_agent` (for endpoint and device inventory, and the client app behind the request) are absent on some actor types, including `anthropic_actor` and `scim_directory_sync_actor`.
*Fix:* treat both as optional. `created_at` still allows time-window correlation with any source.

**Access to compliance data cannot be tied to a credential.**
*Likely cause:* the pipeline looks for a user where the actor is a key.
*Fix:* query with `activity_types[]=compliance_api_accessed`. In the client, read `actor.api_key_id` from activities whose `actor.type` is `api_actor`; it points to a specific Compliance Access Key or Admin API key. Expect gaps, because some calls produce no activity.